An internal auditor at a retail chain keeps finding entries whose memo reads only "adj" and whose costs sit in the wrong store's cost center. She wants reviewers to catch these problems before approval rather than months later.

Four items on the review checklist in the journal-entry-prep skill, which ships in Anthropic's finance plugin, address this. Before approving, the reviewer confirms that the description is clear, specific and sufficient for audit purposes. The reviewer checks that the department, cost center or project coding is correct. Treatment should be consistent with prior periods and with accounting policies. Finally, supporting documentation should be complete and referenced. A memo of "adj" would fail the first of these items, and a charge in the wrong store's cost center would fail the second.